**A blocked agent gets through after an upgrade**

If an agent that your service used to deny is accepted after self-hosted Claude Managed Agents moves up from 0.17.0 or earlier, look at which token claim the rule compares. The subject now ends with `/issuers/<tenant>/agent/<agent-id>` (the tenant is usually `default`), so a rule on the earlier `sub` format silently matches nothing. One fix is to make the rule cover the old `sub` value as well as the new one. The preferred fix is matching on `agent_id`, together with `iss` when more than one issuer is trusted.